**A 400 error after sending back Claude's reasoning**

If a Claude API follow-up request fails with status 400 after your code altered one of the model's thinking blocks, one cause to check is a signature that no longer verifies. Claude's extended thinking returns reasoning in `thinking` blocks, and every one is cryptographically signed over the complete reasoning before any summarization. Replacing even the last four characters of that value gets the block rejected. Return each block byte for byte as you received it, including its `signature` field, whenever the assistant turn is replayed, such as alongside tool results.